A migration script at an airline's IT department moves dozens of Slack channels to a new environment through the Claude Tag API. A few updates fail with `400` and `runner_pool_restricted`. The code comes with one of two messages:

```text
settings.environment_id: names a restricted runner pool, which an organization owner chooses in claude.ai
```

```text
settings.environment_id: this place runs on a restricted runner pool, which an organization owner changes in claude.ai
```

"Place" means a channel or workspace. The refusal works in both directions: the request would put a channel or workspace on a restricted runner pool, or take it off one. The script can collect the affected IDs, and the developer asks an organization owner to make those changes in claude.ai.

The API is in beta (`anthropic-beta: experimental-claude-tag-2026-10-21`) and limited to Claude Enterprise organizations.